Sensitivity label blocking prevents Claude for Excel, PowerPoint, Word, and Outlook from reading documents and email with a Microsoft Purview label that the organization blocks, but it leaves out embedded and linked content. Embedded files are not covered. Neither are links, nor formulas or fields that point to other files. An Excel formula that refers to another workbook is one example of content outside the setting. Label blocking is available on Enterprise plans and applies to sign-in with an account in the Claude organization.